Because a Claude Tag Bundle's write access and read-only lists may not overlap, switching a repository between them takes one request with both lists. Making a repository read-only also means replacing any organization-wide `owner/*` entry that covers it. Below, `acme/api` leaves `repositories` and joins `read_only_repositories`, using the Python `update` call of the Claude Tag API, a beta for Claude Enterprise organizations only:

```python
client = anthropic.Anthropic()

result = client.beta.organization.claude_tag.bundles.repositories.update(
    "capp_011CZkZjLP1cWxj5EtMmdgbq",
    repositories=["acme-labs/*", "acme/web"],
    read_only_repositories=["acme/api", "acme/docs"],
)

for repository in result.read_only_repositories:
    print(repository)
```